Model choice in Claude Code scales every other token cost, according to Lydia Hallie's article of August 14, 2026. A bigger model does more work on both input and output tokens, and the other cost factors, such as token direction and caching, are multiplied by the model's price. Her advice is to use a larger model when the problem is genuinely hard or ambiguous and a smaller one when the work is routine.